**Building and testing TypeScript servers with mcp-builder**

The mcp-builder skill in Anthropic's anthropics/skills GitHub repository gives three steps for building and testing a TypeScript MCP (Model Context Protocol) server. First, verify compilation:

```
npm run build
```

Second, for projects on v2 of the TypeScript SDK (`@modelcontextprotocol/server`), run the self-check script from the skill's v2 guide against the built server. Third, test with MCP Inspector:

```
npx @modelcontextprotocol/inspector
```